# Worked example: keeping a mod's count after `/clear`

Suppose a Claude Code mod shows a counter. It keeps the live number in `$.state` (session state that redraws the pane) and the saved number in `$.store` (a key-value store that persists between sessions). The saved count is 7, and the mod copies it into `$.state` only in its `session.start` hook.

The user runs `/clear`. That command, like `/resume` and `/branch`, resets the `$.state` value to its default, so the pane shows 0. If the button's callback adds one and saves the `$.state` value, the stored 7 is overwritten with 1.

All three commands fire the `classic.SessionStart` event, so the fix is to load from that event as well, using one JavaScript helper:

```javascript
import { atom, read, update } from 'claude-code'

const count = atom({ plugin: 'hello-tabs', key: 'count' }, 0)

async function loadCount($) {
  const saved = Number((await $.store.get('count')) ?? 0)
  await update($, count, () => saved)
}

on('session.start', async ($, e, next) => {
  await loadCount($)
  return next(e)
})

on('classic.SessionStart', { source: ['clear', 'resume', 'fork'] }, async ($, e, next) => {
  await loadCount($)
  return next(e)
})
```

Two details in the filter matter. `/branch` reports its source as `fork`. And `classic.SessionStart` fires at startup and after compaction too, and compaction leaves `$.state` alone, so the filter limits the hook to the three resets.

Now `/clear` leaves 7 on screen, and the next press gives 8.

One hazard is left. `session.start` runs before the first prompt and again on every module reload, and each run replaces the `$.state` value with the stored one. Save to `$.store` on every change so that the stored number is never behind.